**Decision guide: choosing the `config` for a Claude API environment (beta)**

The `config` body parameter of Create Environment (`POST /v1/environments`) comes down to four questions.

**1. Cloud or self-hosted?** Choose `"type": "cloud"` for an Anthropic Cloud environment and `"type": "self_hosted"` for a self-hosted one. A `self_hosted` config has no field other than `type`, so the decisions end there. The optional `networking` and `packages` fields belong to the `cloud` config, and the remaining questions concern them.

**2. Open or restricted network?** Use `{"type": "unrestricted"}` as the `networking` value when the environment should have unrestricted network access. Use `{"type": "limited"}` when access should be controlled. The limited policy is shaped by `allowed_hosts`, `allow_mcp_servers` and `allow_package_managers`.

**3. Does the agent use MCP servers?** On a limited network, set `allow_mcp_servers` to `true` so that the MCP server endpoints configured on the agent can be reached even when they are absent from `allowed_hosts`. An omitted value means `false`.

**4. What has to be installed?** List package names as arrays of strings inside `packages`, under the key that matches the ecosystem:

| Key | Packages |
|---|---|
| `apt` | Ubuntu/Debian |
| `cargo` | Rust |
| `gem` | Ruby |
| `go` | Go |
| `npm` | Node.js |
| `pip` | Python |

The `packages` object also has an optional `type`, whose default is `"packages"`. Combining `packages` with a limited network requires `networking.allow_package_managers` set to `true`.

An Anthropic Cloud environment with open network access and one Python package has this config:

```json
{
  "type": "cloud",
  "networking": {"type": "unrestricted"},
  "packages": {"pip": ["numpy"]}
}
```